Data retention for Claude's code execution tool depends on where the data sits:

| Location | What it covers | How long |
| --- | --- | --- |
| Server-side sandbox container | Uploaded files, execution artifacts, outputs and all other data processed there | Up to 30 days |
| Files API | Files that code execution creates there | Until you delete them |

The 30-day rule belongs to the container environment. A file that code execution creates in the Files API follows the other rule and can be fetched with `GET /v1/files/{file_id}/content`.